An Owner on the Enterprise plan who wants a colleague to administer Claude in Slack doesn't have to make that colleague an Owner. The Owner can set up a custom role and, in the role editor, grant the permission for Claude Tag administration listed under **Product controls**. That permission is **Claude Tag Admin**, and a member of the Claude organization whose custom role includes it becomes a Claude Tag admin.